The tool runner, a beta helper in the Claude SDKs that automates the tool-use loop, supports these models:

- Fable: `claude-fable-5-2`, `claude-fable-5-1`, `claude-fable-5`
- Mythos: `claude-mythos-5-2`, `claude-mythos-5-1`, `claude-mythos-5`, `claude-mythos-preview`
- Opus: `claude-opus-5-6`, `claude-opus-5-5`, `claude-opus-5`, `claude-opus-4-8`, `claude-opus-4-7`, `claude-opus-4-6`, `claude-opus-4-5-20251101`
- Sonnet: `claude-sonnet-5-6`, `claude-sonnet-5-5`, `claude-sonnet-5`, `claude-sonnet-4-6`
- Haiku: `claude-haiku-5-5`, `claude-haiku-4-5-20251001`

That is twenty model IDs across five families.